A nightly job and an engineer at a keyboard should not authenticate to the Claude API the same way when they run the Anthropic Terraform provider. First find out what scope the managed resources require, since that comes before any credential setup. The nightly job, being automation, then uses Workload Identity Federation. The engineer signs in with `ant auth login`, and Terraform uses the profile that the login creates.